**Q: Writing a conference talk on small language models, and I'd like to cite how Claude Haiku 4.5 was checked for safety before release. What should my slide link to?**

Link to the Claude Haiku 4.5 system card. A system card is the document in which Anthropic sets out a model's safety evaluations and the deployment decisions made for it. The one for Claude Haiku 4.5 is here:

https://www.anthropic.com/claude-haiku-4-5-system-card

Be careful not to confuse it with the similarly named system prompt, which is a separate publication: the prompt Claude Haiku 4.5 uses on claude.ai and the Claude apps. For your slide's date line, Claude Haiku 4.5 was released on October 15, 2025, and it is now a legacy model, with Claude Haiku 5.5 as the current Haiku.